**The `vertex` provider in a Claude apps gateway**

`provider: vertex` makes a Claude apps gateway send model requests to Google Cloud's Agent Platform. It goes on an entry in `upstreams`, the `gateway.yaml` section that defines where inference goes, along with a `region`, a `project_id` and an `auth` block. Leaving `auth` empty uses Application Default Credentials, which is preferred over a service account key file.

```yaml
upstreams:
  - provider: vertex
    region: us-east5
    project_id: example-prod
    auth: {}
```